**Q: New to this. Is there some browser feature my page needs before Zoom's web SDK will do HD video?**

There is: HD video in the Zoom Video SDK for Web requires SharedArrayBuffer. The Zoom plugin, a partner-built Claude plugin in anthropics/knowledge-work-plugins, shows in its web reference how to test for it by checking whether `typeof SharedArrayBuffer` equals `'function'`:

```javascript
const sabAvailable = typeof SharedArrayBuffer === 'function';
if (!sabAvailable) {
  console.warn('HD requires SharedArrayBuffer - enable COOP/COEP headers');
}
```

When the check comes back false, the remedy is to enable COOP/COEP headers.